**A new IP range is refused shortly after it was added**

Traffic from a range just added to an organization's IP allowlist may be refused for a while, and traffic from a range just removed may still get through. Both effects last until the change applies, which usually happens within about 15 minutes but can take more time. For that reason, hold off on shifting traffic to a new range right away. This delay follows changes made with the Claude API's beta Replace IP Allowlist endpoint, `POST /v1/organizations/ip_allowlist`.